A Claude Managed Agents (beta) session, meaning an agent instance within an environment, is a stateful resource that stores data. Its transcript persists until the developer deletes it. Sessions are not eligible for zero data retention (ZDR). The single exception to that ineligibility is self-hosted Managed Agents under Legacy ZDR.